Learning how skills are handled on Claude Platform also teaches how their versions are handled, since one pattern repeats at both levels. A path that stands for a whole collection, `/v1/skills` or `/v1/skills/{id}/versions`, accepts `POST` and `GET`. A path that points at one item, `/v1/skills/{id}` or `/v1/skills/{id}/versions/{version}`, accepts `GET` and `DELETE`. These pairings give the Skills API its create, list, get and delete operations for both skills and versions.